Access Transparency on Claude Platform on AWS turns on automatically for one workspace at a time, under Enterprise Frontier Safeguards (EFS) or Enterprise Data Controls (beta on Claude Platform). It has two triggers there: you turn on EFS for the workspace, or you attach a customer-managed key to it. Once on, the feature gives you a record whenever someone at Anthropic views data that it covers.